**`include_archived` and memory stores that Terraform no longer manages**

`include_archived` is the option to use when listing Claude Managed Agents memory stores to find the ID of an archived store. You need it because the Anthropic Terraform provider stops managing a memory store that someone archives. `terraform destroy` then succeeds, but it leaves the store and any documents still in it. Once you have the ID, delete the store through the API.